**Chart-based tunnel: the values a new server touches**

Up to three places in the chart values can change when a Claude Enterprise MCP tunnel deployed by Helm, Argo CD, or `kubectl apply` gains a server. The route goes under `gateway.config.routes`, and proxy setting changes go under `gateway.config`. The third applies only with the chart's egress policy turned on. There, a default rule allows all pods in the release's namespace until the server list gets its first entry, so filling an empty list means entering the existing servers as well. That list is the top-level value `networkPolicy.egress.mcpServers`.